The remote session endpoints of the Compliance API are a pair of read-only calls available to Claude Enterprise organizations. They cover sessions such as Cowork in the cloud and Claude Tag in Slack.

```
GET /v1/compliance/apps/sessions/remote
GET /v1/compliance/apps/sessions/remote/{session_id}/messages
```

The first path lists session metadata, including each session's `id`, owner, `status` and timestamps. The second takes one session ID and returns the transcript of that session, meaning its user prompts, assistant responses, and tool calls and results.